An agent's evals should carry the same structure and mess as the work it will meet. Anthropic's forward deployed engineering team points to historical data that has been sanitized and masked as a way of preserving both, and rates it above the alternative teams may reach for. That alternative is synthetic data, which the team advises limiting to first prototypes, since reaching good eval quality with it is difficult.